The Start tier is where a Claude Platform on AWS organization begins, and there are two ways to leave it for a higher usage tier. The move can happen automatically as the organization builds a history of paid AWS Marketplace invoices, or the organization can request it. A usage tier is a fixed step that pairs rate limits with a monthly spend cap, so reaching a higher one increases the rate limits and the cap together.